The Tomba MCP Server, according to its listing in the Claude marketplace, integrates with the Tomba.io API. Through that integration it provides tools in three areas. The first is email addresses, which it can both find and verify. The second is contact information, which it can enrich. The third is phone numbers, which it can discover. This account of its functions is the listing's own description of the plugin.